Prose below the frontmatter of a Markdown resource file lands in a different place for each Claude API resource kind. It becomes `system` on an agent, `description` on an environment or memory store, and the first message on a deployment, while the frontmatter supplies the request body. Markdown is one of three formats, alongside YAML and JSON. Skills are the only kind without that choice in `ant apply`, the `ant` CLI command available from version 1.30.0.